"Remove other organizations' keys" and "Check the result" are the last two steps of a `limited` sandbox migration in Claude Managed Agents (beta). The first deletes each API key owned by another organization from the places searched at the start: files, repositories, agent prompts, deployments and vault credentials. The second repeats that search. It should confirm that sandbox code makes none of the Claude API calls you listed for moving and that no API key from another organization remains.